Get Project Tags is an endpoint of the Claude Admin API that retrieves the tags of a single project. It uses the `GET` method, and the project is identified by the `claude_project_id` segment of the path. Some projects can't have tags at all. The endpoint is part of the Admin API for project tags, a beta available to eligible Claude Enterprise organizations.

```
GET /v1/organizations/apps/projects/{claude_project_id}/tags
```